A project lead at a consultancy runs client meetings, tracks deliverables and uses Claude daily, but she doesn't write code or design systems. She wonders whether any credential fits someone like her. Claude Certified Associate: Foundations does. Anthropic introduced it on July 23, 2026 as one of three new certifications in the Claude Certification Program, and it validates practical, everyday use of Claude for anyone working on Claude-related projects. It applies to a wide range of roles, including consultants, project leads, and both business and technical experts. To pursue it, she can take the preparation course in the Anthropic Partner Academy, Anthropic's free training platform for partners. The exam itself is available to members of the Claude Partner Network.